**House rules for a lab that shares one Claude API credit balance**

Our research group's Claude Team plan includes monthly Claude API credits, delivered to a linked Claude Console organization. These rules govern how we use them.

**Rule 1: Everyone builds in the linked organization.** A plan links to exactly one Console organization, and that organization can take credits from no other plan. We can't switch the link ourselves, since changing it means contacting support. We chose the organization we intend to build in.

**Rule 2: A project that needs a cap gets its own workspace.** All usage of covered products in the organization comes out of the same balance, so a busy experiment spends credits that other projects could have used. To cap a project, we place it in a separate workspace and set a spend limit on that workspace.

**Rule 3: Nobody saves credits for later.** The credits arrive shortly after the plan payment is processed, and any remainder expires when that billing cycle ends. There is no rollover. If we were on an annual plan, arrival and expiry would both be monthly. Evaluation runs belong in the current cycle when credits remain.

**Rule 4: Whoever manages auto-reload watches the purchased balance.** The organization spends included credits first and purchased credits afterward. Auto-reload, which tops up purchased credits, looks only at the purchased balance. It reloads when that balance reaches the threshold, even if included credits are still unspent.